After merging slides from three analysts, a managing director's associate finds headings, logos and bottom-of-page notes sitting in slightly different spots. She wants a set of reference coordinates to compare each slide against.

The pitch-deck skill of the Pitch Agent plugin, in the anthropics/financial-services repository, includes a PowerPoint XML reference that lists typical element positions. Each is an X and Y pair in EMUs, the measuring unit of PowerPoint's XML. The logo, at top-right, sits at X 10800000 and Y 200000. The title is at 342583, 286603, and the subtitle at 402591, 1767390. The footer shares the title's X value, at 342583, 6435334.

In the markup, a position is held in the `<a:off>` element, so a logo in its typical place reads:

```xml
<a:off x="10800000" y="200000"/>
```

Direct XML editing can corrupt a PowerPoint file, and the reference says always to work on a backup copy.